`refused inner TLS handshake` is one of two proxy log messages marking a failed TLS handshake between Anthropic and the proxy of a Claude Enterprise MCP tunnel; `tls handshake failed` is the other. The handshake is the second point of failure, checked after the tunnel client's connection and before routing to your MCP server. Research preview tunnels need release 3.0.0 or later. On Docker Compose, read the proxy's log from the deployment directory:

```bash
docker compose logs --since 15m mcp-proxy
```